`artifactsDeviceAccessEnabled`, the key that gives live artifacts (interactive pages saved on the device) camera and microphone access in Claude Desktop on third-party (3P) 20.3155.0 or later, has specific behavior on Windows. The camera works from the next start of Claude Desktop after the app has received the key. It doesn't work there if **Keep only your organization ID and restrictions on disk** is on in the Enterprise Admin Console. With the key on, Windows can also ask the user to let Claude use the camera when the user only chooses a microphone, for example to dictate a message.